# The Lifecycle of a Zoom Meeting SDK App on macOS

Anthropic's knowledge-work-plugins repository on GitHub contains a Zoom plugin in the directory `partner-built/zoom-plugin`. It is a Claude plugin for planning, building and debugging Zoom integrations. Its Meeting SDK skill includes a short reference titled macOS Lifecycle Workflow, stored at `partner-built/zoom-plugin/skills/meeting-sdk/macos/concepts/lifecycle-workflow.md`. The reference has two parts: a core sequence of six steps for a macOS app built on the Zoom Meeting SDK (software development kit), and a list of four failure domains, meaning the areas in which such an integration can go wrong.

The core sequence begins with app startup and SDK initialization. The second step is SDK auth callback success, the point at which the SDK's authentication callback reports that it succeeded. Third comes join/start flow selection, where the join flow or the start flow is chosen. The fourth step pairs meeting controller registration with in-meeting feature activation. The fifth is leave/end handling, and the sixth is SDK cleanup and process teardown.

The close of the lifecycle takes two separate steps in this reference. Handling a leave or an end comes first. Cleaning up the SDK and tearing down the process follows it, and nothing comes after that in the sequence. The list therefore covers the app from its startup to the teardown of its process, with three steps before in-meeting features are activated and two steps after.